A program that disregards proxy variables can connect directly from a task's sandboxed shell once every host is allowed. In that state the in-sandbox filter is turned off, each command opens its own connections, and on macOS and Windows the proxy arrives solely through `HTTPS_PROXY`, `HTTP_PROXY` and `NO_PROXY`. Claude Desktop on 3P behaves this way when `*` appears in `allowedEgressHosts`. If that setting holds a list of hosts without `*`, the filter is the only way to the network, even for programs that pay no attention to those variables.